The batching agent loop for Claude Fable 5.1 appends each assistant turn exactly as returned, thinking blocks included, and exits when `stop_reason` is not `"tool_use"`. Otherwise it adds a user turn with only the tool results, then a fresh turn-scoped system message (beta header `mid-conversation-system-clear-at-2026-08-21`). The Python loop body follows, where `response` is the API reply and `tool_results` holds the turn's results:

```python
BATCH_NUDGE = (
    "First privately list what you need next; then request every item "
    "that doesn't depend on another's result in this one response."
)
messages.append({"role": "assistant", "content": response.content})
if response.stop_reason != "tool_use":
    break
# build tool_results here
messages.append({"role": "user", "content": tool_results})
messages.append(
    {"role": "system", "content": BATCH_NUDGE, "clear_at": "next_user_message"}
)
```